**"On failure, change something" (Binder Gauntlet cluster rule 5)**

"On failure, change something" is the fifth rule in the Binder Gauntlet cluster guide in anthropics/life-sciences. When a batch job fails, the Claude Code session reads the Job's status reason, such as `DeadlineExceeded`, `OOMKilled` or a non-zero exit, along with the tail of the log. It then says in one line what went wrong and what will be different, and resubmits. The rule closes with: "Never the same command into the same failure."